A development coordinator at an animal rescue keeps funding leads in email, sticky notes and memory, and cannot say which applications are drafted, sent or dropped.

The grant-rfp-writer skill in Anthropic's Small Business plugin uses a pipeline record for this. Its reference file `opportunity_sources.md` says to keep every opportunity ever touched in one place, each with one of seven states:

- Watching: forecast or anticipated, not yet posted.
- Reviewing: posted, with the go/no-go decision in progress.
- Pursuing: go decision made, drafting.
- Submitted: in, with the submission date and confirmation.
- Won: awarded, and post-award obligations now apply.
- Lost: not awarded, with the debrief if one was taken.
- No-bid: declined, with the reason.

Because lost and declined opportunities stay in the record too, the coordinator can look up old leads as easily as active ones.